**Archiving a Workspace with the Claude API**

The Claude API lets a caller archive a Workspace that belongs to an organization. The operation is named Archive Workspace, and its route is `POST /v1/organizations/workspaces/{workspace_id}/archive`. The Workspace to act on is named in the URL itself: `workspace_id` is a string and is the only path parameter. The endpoint also accepts one optional string header, `anthropic-version`.

When the call succeeds, the Claude API answers with HTTP 200 and a Workspace object. That object carries `"type": "workspace"`, and in the example response its `archived_at` field holds a timestamp, `"2024-11-01T23:59:27.427722Z"`.

The example Workspace object has eleven fields. Three of them hold identifiers with recognizable prefixes:

- `id` begins with `wrkspc_`, as in `wrkspc_01AbCdEfGhJkLmNpQrStUvWx`.
- `external_key_id` begins with `ekey_`, as in `ekey_01SDCCSbTxrXDpWc1phhtcfK`.
- `user_profile_id` begins with `uprof_`, as in `uprof_01SDCCSbTxrXDpWc1phhtcfK`.

The other eight are `archived_at`, `created_at`, `compartment_id`, `data_residency`, `display_color`, `name`, `tags` and `type`. A reader of the example sees both `created_at` (`"2024-10-30T23:58:27.427722Z"`) and `archived_at` side by side in the same object, so the response to an archive request describes the Workspace as a whole and is more than a bare acknowledgement.